The intake form contract is a file, `shared/contracts/intake-form.md`, in the claude-for-manufacturing plugin of the anthropics/claude-plugins-official GitHub repository. At contract version 7, it defines the form that the `customer-inquiry-intake` skill emits and the `quote-build` skill consumes in Chain 1, the plugin's RFQ-to-quote chain, where an RFQ is a customer's request for a quote. Its worked example is a YAML form for a made-up aerospace customer, with one quotable line item and a real constraint violation. The example opens like this:

```yaml
contract_version: 7
site: Fairview
customer: "Example Aerospace"
```